A high school chemistry teacher hears about a building competition and decides not to look further. He figures the prizes will go to people who write software for a living, and he wonders whether anyone outside that profession ever places well.

One result bears on his doubt. In the global Built with Opus hackathon, four of the top five winners weren't professional developers, according to the description of Jun Tsuji's Code with Claude session on the democratization of software development.

The session was billed as drawing on that hackathon for its larger argument. Its description claims that the barrier to building software has fallen, and that the real constraint has shifted from "can you code?" to "can you put the problem into words?"